**When a Console session may be needed to change a federation issuer**

A Console session can be necessary for editing some of an organization's trusted OIDC identity providers, known in the Claude API as federation issuers. What decides it is the scope of the federation rules that the issuer backs. The two scopes outside this caveat are `workspace:developer` and `workspace:inference`; a rule with any different scope brings the caveat into play. This condition applies to Update Federation Issuer, the beta operation at `POST /v1/organizations/federation_issuers/{federation_issuer_id}`.